No server code changes are required to start accepting Identity Assertion JWT Authorization Grants (ID-JAGs) once the vendor has switched on Cross App Access for an environment, which it does when asked. Setups using Standalone MCP Auth are excluded, because the feature is unsupported there. This early access route to the accepting role in MCP Enterprise-Managed Authorization comes from WorkOS, in its AuthKit product.